**Q: My repo has an AGENTS.md, but Claude Code acts as if it never saw it. There's also an old CLAUDE.md two folders up. Could that be related?**

Very likely, since a stray CLAUDE.md is the usual cause. Out of the box, Claude Code uses `AGENTS.md` as project instructions only if it finds no `CLAUDE.md`, `.claude/CLAUDE.md`, or `CLAUDE.local.md` in your working directory or any directory above it. When one of those exists, Claude reads that file and passes over `AGENTS.md`. Your personal `~/.claude/CLAUDE.md` is the exception and doesn't block anything.

Search up the path from where you launch Claude Code for those three filenames. If you want Claude to read both kinds of file, set **Project instructions** to `claude-md-and-agents-md`.